**`claude-haiku-5-5`, `claude-fable-5-2` and `claude-mythos-5-2` in the Anthropic Go SDK**

`claude-haiku-5-5` was added to the Anthropic Go SDK in version 1.79.0, released on 2026-10-07. The same version added typed tool calls for the computer and browser toolsets. `claude-fable-5-2` and `claude-mythos-5-2` came later and arrived together: version 2.8.0 added both of those models on 2026-11-09.